Querying a Dynatrace environment without leaving Claude Code is made possible by two things working together. Live platform access comes from the Dynatrace MCP server, and Dynatrace Skills are used alongside that server. Both are part of the Dynatrace plugin, which is offered for Claude Code in the Claude marketplace on claude.com.